**Which framework for the API wrapper around a Claude support chatbot?**

Flask or FastAPI, for example. Either can wrap your Python chatbot code into an HTTP service, and they are named as examples, so neither one is a requirement. The wrapper itself is meant to be simple: it sits around your function and makes it reachable over HTTP, which gives you the API service that a real-time Claude support chatbot deployment requires. That service could take in the user input and send back the Assistant response in its entirety. It could also offer Server-Sent Events (SSE) for real-time streaming, caching, and context retention. The customer-facing web interface is a separate, second step.